Priya runs IT for a mid-sized architecture firm. Designers keep asking her to switch on integrations for Claude, and she wants to handle those asks from a script of her own.

The beta Connector Requests API on the Claude platform covers this. A Connector Request is an organization's record of members asking for a directory connector, and the API lets the organization list, retrieve, approve and deny those requests. All endpoints sit under `/v1/organizations/connector_requests`. A single request is addressed by the `directory_connector_id` of the connector it concerns:

```
GET  /v1/organizations/connector_requests
GET  /v1/organizations/connector_requests/{directory_connector_id}
POST /v1/organizations/connector_requests/{directory_connector_id}/approve
POST /v1/organizations/connector_requests/{directory_connector_id}/deny
GET  /v1/organizations/connector_requests/{directory_connector_id}/requesters
```

Priya's script can read with the three GET calls and record her decision with one of the two POST calls.